**Restoring access after a faulty custom role migration in Claude Enterprise**

When members have the wrong access after being moved to the "Custom" role in Claude Enterprise, their earlier access can be restored quickly. Returning a member to the built-in role they held before, such as User, brings back that role's fixed permissions at once and ends the effect of custom roles. Before that step, switch off the organization-level features that were turned on for the migration. These steps make up the rollback plan, which ends with fixing the roles and groups and then re-migrating.